The reporting tool on a dairy cooperative's internal Model Context Protocol (MCP) server occasionally locks up on a large milk-collection query and never replies. The developer considered a cron job that restarts everything whenever the assistant appears stuck.

A single argument handles this more cleanly. The assistant runs on Claude Managed Agents (beta), and a Python worker in a self-hosted sandbox serves the server's tools as custom tools. Giving the worker's MCP client a read timeout converts a hung call into an error result, so the call no longer stalls:

```python
from datetime import timedelta
from mcp import ClientSession
from mcp.client.streamable_http import streamable_http_client  # mcp >= 1.24

async with (
    streamable_http_client(MCP_SERVER_URL) as (read, write, _),
    ClientSession(
        read, write, read_timeout_seconds=timedelta(seconds=60)
    ) as mcp_session,
):
    await mcp_session.initialize()
```

The limit here is 60 seconds, passed as a `timedelta`. This session is created once at startup and stays open for the worker's whole life.